"The Prompting Playbook" is a session from Code with Claude, an event run by Anthropic. Its subject is how to apply core prompting principles to agentic systems, meaning systems that plan, act, and adapt. The session was recorded, and its page on claude.com offers the recording to watch.